A statistics graduate student with a Windows laptop does all her terminal work in Ubuntu under Windows Subsystem for Linux (WSL). She created her SSH key there, and logging in to the group's Linux server from the Ubuntu terminal works without trouble. Now she wants Claude Science to run analyses on that server with the same key.

The key is in the wrong place for this. On Windows, the Claude desktop app doesn't use SSH keys or SSH config stored inside WSL. She needs to copy her key to the `.ssh` folder in her Windows user folder.

With the key there, she opens **Science** in the sidebar of the desktop app (version 18.57950 or later), selects **Add compute** under **Remote compute**, selects **Connect over SSH instead** if it appears, and picks the server or selects **Add SSH connection**. Claude then runs shell commands as her, with no sandbox.